**A research agent that trims its own history**

To keep long sessions tidy, a patent-search agent built on Claude Opus 5.5 shortens old messages and swaps its tool list as it moves from searching to drafting. Its developer plans to move to Claude Opus 5.6 by changing only the model ID to `claude-opus-5-6`.

That plan skips a needed step. Anthropic's release notes of December 21, 2026 warned that code written for Claude Opus 5.5 can break on Claude Opus 5.6, for example if it edits a conversation's system prompt, tools, or earlier messages. This agent does two of those three things.

Developers were told to work through the Claude Opus 5.6 migration checklist before switching. The edits named in the warning were only examples, so the developer should cover the whole checklist after reviewing the history-trimming and tool-swapping code.